Makebox is the connector included in Competitor Shop Tracker for Etsy, a plugin in the Claude marketplace for tracking competitor shops on Etsy. The plugin's marketplace listing shows Makebox under "What's included" and states that it connects to `mcp.makebox.ai`. It appears there next to the plugin's six skills, among them compare-etsy-shops and find-tag-gaps.